**Runbook: a threaded MCP agent stops with `pause_turn`**

*Scope.* A Python agent on `claude-opus-5-6` that uses Claude API message threads (beta) and MCP servers. A message thread keeps the conversation on the server for a short time. This agent sets the `thread` field itself on ordinary SDK requests, with `{"type": "create"}` on the first turn and `{"type": "continue", "previous_message_id": ...}` afterward. cURL and the CLI can set the field too.

*Trigger.* A response arrives with `stop_reason: "pause_turn"`.

1. **Check for Resumable Messages.** If the request enables this beta, stop here. Different steps apply after `max_tokens`, `server_timeout` and `pause_turn` stops, and the procedure below should not be assumed.
2. **Hold user input.** The API rejects a new `user` message while the turn is paused.
3. **Resume with an empty message list.** Here `paused` is the paused response, and `servers` and `betas` are the values that the create request used.

```python
resumed = client.beta.messages.create(
    model="claude-opus-5-6",
    max_tokens=1024,
    mcp_servers=servers,
    messages=[],
    thread={"type": "continue", "previous_message_id": paused.id},
    betas=betas,
)
```

4. **Keep `mcp_servers` in the request.** The API stores neither the server URLs nor the authorization tokens, so every request that uses the servers has to list them. A server's authorization token may be replaced with a new one between requests. The rest of `mcp_servers` stays as it was on the create request.
5. **On a 404 error, replay.** Send the full conversation in a new create request, and include the paused response in it.

*With the SDK thread helper.* Steps 3 and 5 become one call with no messages: `send()` in Python, `Send()` in Go and C#, `send_message()` in Ruby. The helper sends the resume request and performs the replay on a 404.